**`claude plugin eval` without a terminal**

`claude plugin eval` (Claude Code v2.1.269 or later) asks `Trust this plugin directory?` before loading a plugin from an untrusted directory. It can't ask when stdin or stdout isn't a terminal, or when the command runs under `--json`. In those conditions the command exits 1. The exit applies only when the prompt is needed: it is skipped for an already trusted directory, for a target that names an installed or skills-directory plugin, and with `--trust-plugin`.